**I assume Consensus only searches PubMed, so it's basically a medical database wrapper for Claude. Is that right?**

No, PubMed is one of three sources. According to its Claude marketplace listing, the Consensus connector searches more than 400 million academic papers drawn from Semantic Scholar, OpenAlex, and PubMed. The process starts when you ask a research question in plain language. Consensus then runs the search across that collection and returns the most relevant studies, which lets Claude's answers cite the research that supports them. The figure of more than 400 million papers is the listing's own claim about the size of the collection.